**Right answers failed on formatting**

An eval expects `4`, the Claude application returns `4.0`, and the row is marked wrong. The same false failure can follow from different capitalisation, extra whitespace, a markdown fence, an added unit, a thousands separator or an answer embedded in a full sentence. Putting the output and the expected value through the same normalisation resolves it, as does allowing a few equivalent forms. The underlying fault is an overly rigid exact-match or substring grader.